# Worked example: moving hosted Managed Agents scripts to a self-hosted server

A developer has three tools written for Anthropic's hosted Claude Managed Agents service: a Python SDK script, a few `ant` CLI commands, and a cURL script. Her company requested self-hosted Claude Managed Agents through its Anthropic account team, and she now runs the quickstart stack locally.

The server's API matches the hosted one, so her job comes down to swapping two values. The base URL becomes the server's address, and the server API key takes the place of her Claude API key.

She opens a fresh terminal, moves to the directory with the stack's `.env` file, and runs:

```bash
export ANTHROPIC_BASE_URL=http://127.0.0.1:8400
export ANTHROPIC_API_KEY=$(grep '^CMA_SERVER__API_KEY=' .env | cut -d= -f2)
```

**The Python script.** Its client setup stays untouched, since the SDK picks up both variables:

```python
from anthropic import Anthropic

client = Anthropic()
```

**The CLI commands.** They need no redirection either. In this terminal, `ant beta:agents list` goes to her server, as does every other `ant` command.

**The cURL script.** This one needs an edit. Its URLs contain `https://api.anthropic.com`, so she replaces each occurrence with `$ANTHROPIC_BASE_URL`.

Later she wants to use Claude Code and to run a `docker compose` command. She does both in a different terminal. The two programs read `ANTHROPIC_BASE_URL` and `ANTHROPIC_API_KEY` as well, and for that reason the first terminal is reserved for calls to the server.

If her team later deploys the server on Kubernetes, she sets the same two variables with that deployment's values and keeps its port-forward running while she works.